**Once a model is trained in Faraday, how does Claude actually get the predictions out to our CRM or ad platform? I'm new to the terminology.**

Delivery with the Faraday connector uses two objects that Claude assembles for you. A Scope combines a population with a payload, so it settles which people are covered and what is sent about them. A Target then sends the result to a destination. What gets delivered is per-person fields and predictions. The destinations include ad platforms, ESPs, CRMs/CDPs, data warehouses, files and webhooks, so both your CRM and your ad platform belong to supported categories. The connector's tools include `create_scope` and `create_target`.